**Does my Managed Agents webhook handler need to be idempotent, and if so, what key should I store?**

Yes, because one event can reach the same endpoint more than once. The key is the top-level `event.id`, which stays identical across all delivery attempts of an event and has the same value as the `webhook-id` header. It identifies the event, not the delivery. Avoid `webhook-timestamp` as a key, since it is re-stamped on each attempt. In a Flask handler using the Python SDK, where `seen_event_ids` is your own store of processed IDs:

```python
event = client.beta.webhooks.unwrap(
    request.get_data(as_text=True),
    headers=dict(request.headers),
)
if event.id in seen_event_ids:
    return "", 204
seen_event_ids.add(event.id)
```